Kenji runs Claude Code from the root of a monorepo with the sandbox on. Claude has edited several files in `services/search/`, yet the indexing procedure stored in `services/search/.claude/skills/` never becomes available. He turns the sandbox off and asks for another edit, with the same result.

The procedure is a nested skill, a `SKILL.md` instruction folder below the directory where the session started. Normally Claude Code loads it when Claude first reads or edits a file in that subdirectory. While the sandbox is on, that loading doesn't happen, and it stays off until Claude Code is restarted after the sandbox is turned off, which explains Kenji's second attempt. He has two ways to use the skill: start Claude Code inside `services/search/`, or move the current session there:

```text
/cd services/search
```

Adding the new directory's project skills through `/cd` requires v2.1.246 or later.